**To cap a Claude Managed Agents session at five dollars in Rust, I wrote `.amount("5")`. Correct?**

That asks for five cents. A Managed Agents budget amount is a string counted in cents, so five dollars is `"500"` and twenty-five dollars is `"2500"`. In the Anthropic Rust SDK the value is a `BetaMonetaryAmount`, which pairs the amount with a currency:

```rust
use anthropic::types::beta::{BetaCurrency, BetaMonetaryAmount};

let five = BetaMonetaryAmount::builder().amount("500").currency(BetaCurrency::Usd).build();
let twenty_five = BetaMonetaryAmount::builder().amount("2500").currency(BetaCurrency::Usd).build();
```

Wrap whichever you need in `BetaManagedAgentsBudget::limit(...)` and pass it to `.budget(...)` on `SessionCreateParams` before calling `client.beta().sessions().create(params)`. The budget belongs in those creation parameters, since one can't be added to a session that already exists.